A reviewer who narrows the Claude API skill's hillclimb eval report to the `val` split can trust that the percentage on screen describes exactly the rows that remain. The same holds for tag filters. No precomputed number could drift out of step, because the renderer derives every aggregate while rendering `report.html`. The data behind each `% (n/N)` figure is `examples[].results` in the hillclimb state schema (v2), which maps each variant id to an array of `RepResult` entries.